An architecture practice has two requests on the same board. Developers want a drawing-review agent to call the firm's internal materials library, and partners want to ask about that library while chatting in claude.ai. The team lead assumes that one connection will serve both groups.

Two connections are needed, because the kind of tunnel follows from where Claude runs. For the agent, an MCP tunnel on Claude Platform (research preview) connects a workspace to private Model Context Protocol (MCP) servers, which makes them callable from Claude Managed Agents and the Messages API. For the partners in claude.ai, the firm sets up a separate MCP tunnel in Claude Enterprise.

The lead plans them as two pieces of work. The Claude Enterprise tunnel comes with its own network requirements and its own security model, so the firewall rules and review done for Claude Platform cannot be assumed to carry over.